`disabledBuiltinTools` is an object-array key for Claude Desktop on third-party (3P) deployments, available since 1.2581.0. It blocks built-in tools by tool name or by permission rule, such as `Read(//etc/**)`. Full paths start with `//`, and a relative rule covers only a Code project folder, where Code is one of the app's two parts. `Bash(…)` rules apply only in Code, and not to `PowerShell`. Command rules are not a security boundary, and shell commands do not fully follow file-path rules. Only Code's sandbox (`allowedWorkspaceFolders`) hides a denied folder from its shell, so deny the full path.